# Troubleshooting: Download Code Artifact Version Content requests

These entries cover the Claude Compliance API endpoint that streams one version of an Artifact.

**You are unsure whether the URL is built correctly.** Compare it with the route, `GET /v1/compliance/apps/code/artifacts/{artifact_id}/versions/{version_id}`. Two strings belong in the path: `artifact_id` follows `artifacts/`, and `version_id` follows `versions/`.

**The response is `404`.** Check that the first path value is the Artifact ID, which is a tagged ID in the style of `cart_abc123`. A `404` means that the Artifact doesn't exist, the API key cannot read it, or the version is no longer kept. It also appears when the organization's customer-managed encryption key can't be used, in which case you retry once the key is usable again.

**You are unsure which headers to send.** Include `anthropic-version`, a string header that the endpoint does not mark as optional. The `x-api-key` header is an optional string.

**The response is `422` with `error.details.error_code` set to `multi_file_unavailable`.** The version cannot be delivered as a single file, for example because it consists of several files. Add `multi_file_format=zip` when the error's message says to. That setting asks for a ZIP archive that contains an index called `files.json`.

**The same `422` returns after you add `multi_file_format=zip`.** Check whether the Artifact is a Claude Doc or a Claude Sheet, meaning its `artifact_type` is `claude_docs` or `claude_sheets`. Versions of those Artifacts are never delivered as a ZIP, and one with more than one file produces this error with or without the parameter. Fetch the Doc's text or the Sheet's data with `GET /v1/compliance/apps/code/artifacts/{artifact_id}/content?multi_file_format=zip`.